**Why a downgrade plus an edit raises no error**

A request edits an earlier message and, at the same time, moves the conversation from Claude Fable 5.1 to an older model that cannot read Fable 5.1 thinking. With `prefix_mismatch_behavior` set to `"error"`, a 400 might seem certain, yet the Claude API lists just `model_binding_mismatch`. Unreadable thinking blocks are left out before anything compares the history, so the edit has no block to be tested against. This follows from the sequence in preserved thinking: the model check (can this model read the block?) precedes the prefix check (is earlier content unchanged?).